Scanned PDFs reach a genealogy app with names like `scan_0042.pdf`. The developer copied an example that gave each document a title and switched citations on, and now wonders whether a title must be made up for every scan before Claude can read it.

No title is needed. A `"document"` content block, the Messages API item that carries a PDF or text document, works with just `type` and `source` when it references a Files API upload:

```python
block = {"type": "document", "source": {"type": "file", "file_id": uploaded.id}}
```

In this Python snippet, `uploaded` is the result of `client.files.upload` (SDK 0.124.0 or later). The fields `title` and `citations` are both optional. The app can add `"title"` where a scan has a meaningful name, and `"citations": {"enabled": True}` where it wants citations enabled. The Files API is not offered on Amazon Bedrock or Google Vertex AI.